**Q: Am I right that the trademark part of ip-legal's infringement triage only gets into dilution when the mark is famous?**

Yes. For trademark matters, the infringement-triage skill in claude-for-legal's ip-legal plugin walks the relevant circuit's confusion test and adds two further topics conditionally. Dilution comes in if the mark is famous, and false advertising comes in if there is a comparative claim. A typical trademark request, taken from the skill's examples, looks like this:

```
/ip-legal:infringement-triage "competitor launched a tool called APEXSEED in class 9 — we have APEXLEAF registered in class 9; likely confusion?"
```

The skill tells Claude to answer with a flag list showing which way the factors cut and never to conclude on confusion itself.